Claude Fable 5.2, Claude Opus 5.6 and Claude Haiku 5.5 form the current Claude lineup alongside Claude Sonnet 5.6. Per million input / output tokens, Fable 5.2 costs $8 / $40, Opus 5.6 costs $4 / $20, and Haiku 5.5 starts from $0.10 / $0.50. Adaptive thinking is always on for Fable 5.2 and Opus 5.6, and Haiku 5.5 supports adaptive thinking. Reliable knowledge cutoffs are June 2026, October 2026 and June 2026 respectively. Each has a 1M-token context window and 128K max output on the synchronous Messages API.